**Q: What video sizes can I ask the Zoom Video SDK for on Windows, and do I have to pick one myself?**

You can leave the choice to the SDK. The Windows Video SDK page of the Zoom plugin for Claude (Anthropic's knowledge-work-plugins repository) lists six resolution options, five of them fixed:

- `ZoomVideoSDKResolution_90P` is 160x90.
- `ZoomVideoSDKResolution_180P` is 320x180.
- `ZoomVideoSDKResolution_360P` is 640x360.
- `ZoomVideoSDKResolution_720P` is 1280x720.
- `ZoomVideoSDKResolution_1080P` is 1920x1080.

The sixth, `ZoomVideoSDKResolution_Auto`, lets the SDK choose, and it is the one the page marks as recommended. It is also the value used in the page's example for the Canvas API, the path in which the SDK renders video into your window.